**I modeled the grader's verdict as a boolean, pass or fail. A colleague says that's too narrow for Managed Agents outcomes. Who's right?**

Your colleague. In Claude Managed Agents (beta), the `result` field of `span.outcome_evaluation_end`, the event reporting how a grading round ended, takes one of five values: `satisfied`, `needs_revision`, `max_iterations_reached`, `failed` or `interrupted`. A boolean would merge cases that mean very different things. `needs_revision` means another iteration is starting, `max_iterations_reached` means grader cycles have run out, `failed` means the rubric fundamentally doesn't match the task, and `interrupted` follows a `user.interrupt`. A Python type that fits:

```python
from typing import Literal

OutcomeResult = Literal[
    "satisfied",
    "needs_revision",
    "max_iterations_reached",
    "failed",
    "interrupted",
]
```